**Allowing nil within array and hash types in Ruby schemas**

Support for `nil` in Anthropic Ruby SDK input schemas (subclasses of `Anthropic::BaseModel`) reaches beyond individual field declarations and into collection types. Both `ArrayOf[...]` and `HashOf[...]` take the option that permits it, which is `nil?: true`, placed between their brackets. `Anthropic::ArrayOf[String, nil?: true]` is one example, and the declaration below applies it with `Passenger`, another `Anthropic::BaseModel` subclass.

```ruby
required :passengers, Anthropic::ArrayOf[Passenger, nil?: true]
```